**When async tools meet a runner that can't handle them**

Combine the Messages API's async tools with the SDK tool runner (beta), and a call from Claude to the feature's wait tool goes unfulfilled. The runner has no async tools support, so it replies the same way it replies to any tool name it can't match, with an unknown-tool error. In practice the text looks like `Error: Tool 'wait' not found`. Moving from the runner to a manually written async tool loop is the way to use the feature.